**Q: I'm new to agents. In the Slack × Claude Managed Agents bridge from Anthropic's claude-quickstarts repo, can a Slack user trick the agent into doing something bad?**

Yes, that risk is real. The prompt is whatever a Slack user typed, so the quickstart treats message text as untrusted input. The agent has the full toolset (`bash`, web fetch) under the `always_allow` permission policy, it runs in a sandbox with unrestricted egress, and nobody approves any step.

There is one mitigation built in: `src/agent.ts` wraps the message in `<slack_message>` tags, and the system prompt tells the agent that tagged text is data. That lowers the odds that an injected instruction is followed, but it does not remove them.